**All the Fable models draw on one shared rate limit, right? So I can point production at Claude Fable 5.2 without rechecking capacity?**

No. Claude Fable 5.1 and Claude Fable 5 do share one rate limit, which is probably where that impression comes from, but Claude Fable 5.2 isn't part of it. The newer model has a rate limit of its own.

Once you change the model name from `claude-fable-5-1` to `claude-fable-5-2`, your requests fall under that separate limit. What you know about headroom on the shared Claude Fable 5.1 and Claude Fable 5 limit doesn't tell you what is available on Claude Fable 5.2. Look up your rate limits for Claude Fable 5.2 first, and move production traffic after that check.